Players at a tabletop club ask a rules bot about the same tournament handbook all weekend, and the bot's Python backend sends the entire PDF along with every question. The Claude Files API removes that repetition. The handbook is uploaded once, and the upload response contains an `id`. Each Messages API request passes that value as `file_id` inside a content block, so the file's content isn't sent again.

```python
uploaded = client.files.upload(
    file=("handbook.pdf", open("handbook.pdf", "rb"), "application/pdf"),
)
file_id = uploaded.id

response = client.messages.create(
    model="claude-opus-5-6",
    max_tokens=1024,
    messages=[
        {
            "role": "user",
            "content": [
                {"type": "text", "text": "Please summarize this document for me."},
                {
                    "type": "document",
                    "source": {"type": "file", "file_id": file_id},
                },
            ],
        }
    ],
)
```

A `file_id` reference works on any model that supports the file's type. Any API key with access to the workspace can access the file, so the backend keeps IDs on the server and never accepts one from a player.